**Moving an existing Java call over to the beta endpoint: can my imports stay as they are?**

*My working code imports `com.anthropic.models.messages.MessageCreateParams` and gets a `Message` back. I plan to just insert `.beta()` in the chain.*

Two imports change as well. The Anthropic Java SDK contains two separate classes that share the name `MessageCreateParams`. The one you import now, in `com.anthropic.models.messages`, is the non-beta class. Calls made with `client.beta().messages().create(...)` use the class in the beta package, and they return a `BetaMessage`:

```java
import com.anthropic.models.beta.messages.BetaMessage;
import com.anthropic.models.beta.messages.MessageCreateParams;
```

Since the simple names are identical, check the package line when reading or reviewing such code. Remember to add the feature's beta header with `.addBeta()` on that builder too.